How much expertise a source has, how current it is, whether it may be biased, and whether several sources agree: the claude-agent-sdk-demos research agent weighs its evidence by these four measures when verifying a claim. Their names are authority, recency, objectivity and corroboration. The `/fact-check` command lists them for Claude under its step titled "Source Quality Evaluation".